Audit events and usage figures from the period when an agency worked in the web app are not available for administrators to download. Someone searching for them after the move to Claude Desktop might try the two likely places in Claude for Government, the Compliance API and the Analytics page, but neither one contains any activity from the retired Claude for Government Web.